**What decides how long a Claude Opus 4.8 response is when my prompt says nothing about length?**

The model's own estimate of how complex the task is. Claude Opus 4.8 does not default to a fixed verbosity; it calibrates response length to the request. In practice, simple lookups usually get shorter answers, while open-ended analysis usually gets much longer ones. Asking for a unit conversion and asking for a comparison of two system architectures can therefore produce very different amounts of text from the same setup. That variation is expected behavior on this model. If your product depends on a certain style or verbosity of output, you might need to tune your prompts to get it.